A tenant usage key (beta, Claude for Government) reads every organization in its tenant that isn't excluded, for as long as the **Tenant usage keys** setting is on for the tenant. An excluded organization is one whose own **Config** settings keep it out of these keys' reach. Both active and deactivated organizations are readable. The key's reach also extends backward, to usage that happened before the setting was turned on.